**What actually puts memory files on the machine when Claude Managed Agents runs on our own infrastructure? Is it the same FUSE mount as in the cloud?**

No. On a `self_hosted` environment, that job belongs to `EnvironmentWorker`, the SDK worker available for Python, TypeScript and Go. It downloads each memory store attached to the session (a memory store is a set of small text files that persists across sessions, in public beta) into `/mnt/memory/<store-name>/`, then reconciles that local copy with the store on an interval.

Check which worker you run, because the `ant` CLI worker does not mount memory stores at all. Memory stores are also unavailable on self-hosted environments on Claude Platform on AWS or Claude Models on Google Cloud (Anthropic managed).